**Q: I've got a sprawling codebase to understand before changing anything, plus unrelated errors in several files. Would subagents in Claude Code help with either?**

Both cases match Anthropic's April 2026 guidance. For the research, the signal is that gathering context requires reading dozens of files. A subagent, which works in its own context window, can explore the codebase and return a summary, so the main conversation stays clean and receives synthesized findings instead of raw content. For the errors, the signal is that the sub-tasks have no dependencies between them. Parallel subagents suit that situation, and the guide says three working simultaneously generally finish in less time.